The tool runner (beta) in the Claude API's Python and TypeScript SDKs, which drives the tool-use loop for you, resumes `pause_turn` responses by itself starting with `anthropic` 1.1.0 and `@anthropic-ai/sdk` 0.121.0. `pause_turn` is the stop reason returned when the server-side tool loop reaches its iteration limit. Every automatic resume counts toward the runner's `max_iterations`.